**Q: Getting 401s and signature errors from the Zoom Meeting SDK on web. Where do I look?**

Start with the backend and the credentials. The fast decision tree in the Meeting SDK Web Client View 5-Minute Preflight Runbook, part of the Zoom plugin in Anthropic's knowledge-work-plugins repository, maps 401 or signature errors to three suspects: the claims in the backend-generated signature, time skew, or a mismatch in the app credentials. Time skew means clocks that disagree. The app credentials in question are the Meeting SDK app's Client ID and Secret, and the signature is the Meeting SDK signature/JWT that your backend produces.